**Growing the conversation history with less effort**

Every turn of a conversation with Claude on Amazon Bedrock adds another dictionary to a message list that your code maintains. Two small functions that you define yourself in Python make this easier, one for what the user says and one for what Claude answers. A question is appended by `add_user_message`, and a reply is appended with `"role": "assistant"` by `add_assistant_message`.

```python
def add_user_message(messages, text):
    messages.append({"role": "user", "content": [{"text": text}]})

def add_assistant_message(messages, text):
    messages.append({"role": "assistant", "content": [{"text": text}]})
```